**Installing a chosen Claude Code release from the Windows CMD prompt**

When Claude Code 2.1.89 is needed on a Windows machine and the shell is CMD, the version goes in the middle step of the three chained commands:

```batch
curl -fsSL https://claude.ai/install.cmd -o install.cmd && install.cmd 2.1.89 && del install.cmd
```

For the stable release channel, that middle step reads `install.cmd stable`, and the download and cleanup steps stay unchanged. With nothing in that position, the latest version installs. The value is an argument to `install.cmd`, the CMD script of the native installer.